A respiratory therapist building a lung-disease dataset hits a note with two different FEV1 values, one measured before a bronchodilator and one after. He wonders which number an extraction will keep. The clinical-note-extract skill in Anthropic's anthropics/healthcare GitHub repository looks first to the schema's `description` for that variable. When candidates conflict, Claude is told to emit the one the `description` selects, for example "post-bronchodilator". If the description does not disambiguate, Claude emits the most recent or most specific value and adds a `flag` noting the conflict with both spans, the verbatim passages from the note. Writing "post-bronchodilator" into the description settles his case directly. Leaving the description vague still yields one value, together with a flag showing both competing passages.